**Our dashboard counts every completed fallback retry as "credit redeemed." Accurate?**

*Finance says the numbers look too good.*

Finance has a point. A retry on a fallback model can succeed while the credit from the refusal's token goes unapplied. For fallback credit (beta, header `fallback-credit-2026-07-01`), count from `usage.fallback_credit.status` in the retry's response rather than from the success of the call. A status of `redeemed` means the credit applied. A status of `not_applied` means it didn't, and `reason` names the check that failed. Those cases aren't always lost: a corrected retry can often still redeem the token within 5 minutes, so surface `reason` quickly enough for your code to act on it.